A consultant has just been given access to a client's Salesforce org and needs to learn which kinds of records exist and what fields each one has. The salesforce-api skill in Anthropic's claude-tag-plugins repository points to two Salesforce REST API calls of very different weight.

`GET /sobjects` is the global describe. It is lightweight and gives per-object flags: `queryable`, `createable`, `updateable`, `deletable`, `custom` and `searchable`. That is enough for him to see which objects are custom and which he can write to.

For one object's full schema he calls `GET /sobjects/{type}/describe`. The response contains `fields[]`, where each field has `type`, `length`, `createable`, `updateable`, `nillable`, `picklistValues`, `referenceTo` and `relationshipName`, plus `childRelationships[]` and `recordTypeInfos[]`. This call is heavy, and the reference says to cache it, so his tool should store the result and reuse it.